Site reliability engineers at a DNS hosting provider want Claude to have a new log-search toolset in the incident channel in Slack. They also want the incident toolset copied to a training channel. A developer assumes that two API calls will cover it.

Neither change is possible through the Claude Tag API, because a Claude Tag on-call setup manages the incident channel and the incident toolset is that setup's Bundle. A Bundle is a named set of access that is attached to a Slack channel or workspace. The API can't attach or detach an on-call setup's Bundle, which rules out the training channel. It also can't change attachments where the setup manages the channel or workspace, which rules out adding log search there. Automation should leave out that Bundle and those places. The API is in beta, for Claude Enterprise organizations only.